How can a script authenticate with a key that it is unable to read? The developer of a solar-panel monitoring agent wants calls to the inverter vendor's API to succeed while the model never handles the key.

An environment variable credential in a Claude Managed Agents (beta) vault works this way. Sandbox code sees a placeholder, and Managed Agents swaps in the real secret only in outgoing HTTPS requests to hosts that the credential allows.

Two things weaken the protection. If the credential's `networking` is `unrestricted`, the swap happens for any host that the environment lets the sandbox reach, so it should be `limited` to the vendor's hosts. And if a service sends the secret back, as an endpoint that echoes request headers does, the real value comes within the model's reach.

Environment variable credentials are not available with self-hosted sandboxes.